**Claude Fable 5.2 and Claude Mythos 5.2: the advisor rule**

A `claude-fable-5-2` or `claude-mythos-5-2` executor, set as the top-level `model` in a Claude API request with the beta advisor tool, accepts just `claude-mythos-5-2` or `claude-fable-5-2` as advisor. Anything else returns a 400, and that includes `claude-fable-5-1` and `claude-mythos-5-1`. Forced `tool_choice` is rejected by both executors as well. This request fragment shows an accepted pairing:

```json
{
  "model": "claude-fable-5-2",
  "tools": [
    {"type": "advisor_20260301", "name": "advisor", "model": "claude-mythos-5-2"}
  ]
}
```